An associate at an investment firm asks a general-purpose assistant to compare a company with its competitors. The table looks polished, but her managing director rejects it: the peer set is wrong and the ratios aren't the ones the team cares about. She wonders what went wrong.

Strib Walker, Head of Product at the finance AI platform Rogo, described this gap in a Q&A with Anthropic. Finance demands very bespoke tools, he said, and the difference between "looks right" and "is right" is enormous. What counts as right varies by specialty, firm, industry, team, and even individual senior preferences. In his view, general models may understand standard line items from a 10-K filing but often miss nuances: which ratios matter most, which peers are appropriate, or how information should be presented. He said those details are critical to professionals and can change the interpretation entirely.